Instructions and harnesses often outlive the model they were written for. When Claude Fable 5.2 or Claude Mythos 5.2 takes over such a setup, Claude Platform has advice on that older material. The same guidance addresses subagents, approvals, progress updates, code ownership, early stopping, effort, built-up caution, reports and refusals, with prompt text and a stated sequence for applying it. All of this is on "Prompting Claude Fable 5.2", at `https://platform.claude.com/docs/en/build-with-claude/prompt-engineering/prompting-claude-fable-5-2.md`.